Tomasz just enabled and started the `agent-proxy` systemd unit on a Linux VM. His habit is to look for a running process and call the job finished, but he wants firmer proof before telling his team that the service works.

The self-hosted Agent Proxy (public beta), which runs through Claude Code, has two checks to run on the VM. The first is readiness, which should answer 200 within about 30 seconds:

```bash
curl http://127.0.0.1:8081/readyz
```

The second is the `doctor` command, which should pass:

```bash
claude self-hosted-agent-proxy doctor --key-file <path>
```

Tomasz runs `doctor` as the proxy's account, replaces `claude` with the full path of that account's `claude`, and puts the Agent Proxy key file's location in place of `<path>`.